**Q: New to Claude here. My app sorts short support messages into categories, and separately runs a coding agent. Should both use the same effort setting?**

Probably not, because the effort level should fit the task. Effort, set with `output_config.effort` in the Claude Messages API, trades thoroughness against token use.

Simple or speed-sensitive jobs such as your message sorting suit `low`, which can cut response times and costs significantly. Your coding agent sits on the other side: agentic coding and complex reasoning benefit from higher levels, which spend more tokens to gain capability. The exact starting point depends on the Claude model you use, so try candidate levels on both workloads before you deploy.